# Checklist for Primary Owners: timing a Claude organization data export

This checklist is for Primary Owners of Claude Team and Enterprise plans. The order of events affects what an export of the organization's data can capture.

**Before starting**

- [ ] Export before anything you want is deleted. Messages, files, and projects that have been removed don't appear in an export initiated after the deletion. Manual deletion by individual users and deletion through enterprise retention settings have the same effect.
- [ ] Ask users to download the Word, Excel, PowerPoint, and PDF files that Claude created for them. Exports skip these files, and users can get them from the chat only while they're available. Retrieval through the Compliance API may also be possible for Enterprise organizations that use it.

**Starting the export**

- [ ] Open the Claude web app or Claude Desktop.
- [ ] Go to Organization settings > Data and privacy and click "Export Data".
- [ ] Don't look for the personal "Export data" button. Primary Owners never see it, even with "Allow members to export their own data" turned on, and they export the whole organization's data instead.

**Afterward**

- [ ] Allow for a small delay while the export is generated.
- [ ] Check the email address associated with your account, where the download link is sent once processing completes.
- [ ] Download the file right away while signed in, because the link expires 24 hours after it's created and may work only once.